Assembled is a support operations platform that coordinates human support agents in partnership with AI agents. Its product Assembled Assist, an omnichannel AI agent and copilot, relies on Anthropic's Claude. Anthropic's customer case study of the company describes the platform as holistic and says it enables Brooks, Warner Brothers, Robinhood and Stripe, among others, to deliver support at scale.